**Is `claude-sonnet-4-6` next on the chopping block?**

*We moved to `claude-sonnet-4-6` a while back. A teammate insists it shuts off on February 17, 2027. Should I panic?*

That date is a floor, not a scheduled shutdown. `claude-sonnet-4-6` is Active, meaning fully supported and recommended, and its tentative retirement is "not sooner than" February 17, 2027. It has no deprecation date, and Anthropic gives at least 60 days' notice before retiring a publicly released model.

It does have the nearest floor among the four Active Claude Sonnet models. `claude-sonnet-5` will not retire sooner than June 30, 2027, `claude-sonnet-5-5` not sooner than September 28, 2027, and `claude-sonnet-5-6` not sooner than December 21, 2027. These dates hold on Anthropic-operated platforms such as the Claude API, while partner-operated ones like Amazon Bedrock keep separate schedules.